**Q: My fallback retry gets a 400 from the backup model. Shouldn't the Claude SDK middleware adapt effort and speed for me?**

It won't. The client-side refusal fallback middleware, a beta SDK feature, leaves your settings as they are when it retries on a fallback model. If that model doesn't support the effort level or `speed` carried over from the request, the result is the model's 400 error. The fix is to set suitable values on the fallback entry itself.

There is one setting the middleware does change. A request with

```json
{"thinking": {"type": "between_tools"}}
```

is retried with thinking sent as `disabled`, unless the entry's own `thinking` applies.